`POST /v1/agents/{id}` and `sessions.update()` differ in scope in Claude Managed Agents (beta).

```
POST /v1/agents/{id}   the agent object
sessions.update()      tools or mcp_servers on one running session
```

The first updates the existing agent. A change bumps its version, so new sessions that are not pinned to a version pick it up, while running sessions keep theirs. An agent managed with the `ant apply` CLI command is changed through its file instead. The second call affects a single running session and leaves the agent object untouched.